**Q: Solo dev, small account. Is there an application or approval step before I can try Claude Fable 5.2, and what kind of job is it meant for?**

On the Claude API, Claude Fable 5.2 is available to all customers, so a small account qualifies. Use `claude-fable-5-2` as the model ID. You may be thinking of Claude Mythos 5.2, which is the model limited to organizations verified through Anthropic's verification programs.

Claude Fable 5.2 is built for two kinds of work: demanding reasoning, and long-horizon agentic work, meaning agent tasks that run over many steps. The "all customers" statement applies to the Claude API specifically, so check availability separately if you plan to reach the model through another platform.